**Defining confidential information and its carveouts in the triage-nda skill**

A non-disclosure agreement (NDA) protects whatever it defines as confidential information, and carveouts are the exclusions that remove certain information or disclosures from that protection. The triage-nda skill, part of the Legal plugin in Anthropic's GitHub repository anthropics/knowledge-work-plugins, screens both the definition and the carveouts.

On the definition, the skill wants a reasonable scope. It says to avoid overbroad wording such as "all information of any kind whether or not marked as confidential". The standard exclusions should be defined, and neither publicly available information nor independently developed materials should be classed as confidential. Some NDAs require information to be marked as confidential. Where that requirement exists, the skill asks whether it is workable, and it regards written marking within 30 days of oral disclosure as standard.

The screening checklist then lists five standard carveouts, all of which should be present. Public knowledge covers information that is or becomes public through no fault of the receiving party. Prior possession covers what the receiving party already knew before disclosure. Independent development covers information created without use of or reference to the confidential information. Third-party receipt covers information obtained rightfully from a third party without restriction. Legal compulsion is the right to disclose when law, regulation or legal process requires it, with notice to the disclosing party where such notice is legally permitted.

When an organization has configured no NDA playbook, the skill's defaults require four standard carveouts by name: information that is independently developed, publicly available, rightfully received from a third party, or required by law to be disclosed.